# Worked example: splitting an agent project between repo and application

A team is building a support tool on Claude Platform with one agent and one environment. They need to decide which calls go through the Anthropic CLI (`ant`) and which go through an Anthropic SDK.

**Step 1: get the CLI onto each machine.** A developer on macOS uses Homebrew. Another has Go 1.26.11 or later and builds from source.

```sh
brew install anthropics/tap/ant

go install github.com/anthropics/anthropic-cli/v2/cmd/ant@latest
```

**Step 2: store the static resources as files.** The agent definition goes in `agents/`, the environment definition in `environments/`, and `claude-lock.json` sits with them in the repository. A developer syncs changes by running `ant apply` by hand, and the CI pipeline can run the same command. Inspection happens from a terminal.

**Step 3: write the dynamic part in application code.** Each incoming ticket is a task, so the application calls `sessions.create()` once per ticket. It reads the session's events with `events.stream()`, reacts to tool calls, and sends events with `events.send()`. Sessions and events make up the data plane, the part that changes with every task and turn. The static definitions from step 2 belong to the control plane. This matches the guideline of CLI for the control plane and SDK for the data plane, although both tools talk to the same API.

**Step 4: check credential order on both sides.** A current SDK resolves credentials in the same order as `ant`, without the CLI's cloud platform steps. If the application runs on Python SDK before 2.0, TypeScript SDK before 1.0 or PHP SDK before 1.0, the active profile is tried before Workload Identity Federation, and on TypeScript so is a `default` profile.